A Cyber Verification Program (CVP) application is editable only until it is submitted. CVP is Anthropic's program that lets verified security professionals use Claude with fewer interruptions from cyber safeguards, and its applicants can review and revise their answers freely beforehand. Once the application is sent, two things become impossible: changing it and canceling it. An applicant who is not approved can apply again after seven days.